A sign-in with offline access is the recovery step after a Sign in with Claude (beta) refresh fails with `invalid_grant`. Offline access is what a user approves so that the app can keep its access, and the app should include it in the new sign-in. The step has a side effect: it ends the tokens that the same user holds on other devices. When an app keeps tokens on each device, it should leave the start of that sign-in to the user.